A language school's PHP portal has a conversation-practice bot that remembers each learner's weak spots. The developer began from sample code that holds everything in an array, then pointed it at the server's disk and changed nothing else. It now opens any location it is handed.

This is the Claude memory tool, whose file operations are run by a handler in the application. That handler has two duties: implement every memory command, and reject any path outside `/memories`. The second guards against path traversal, where a requested path escapes the intended directory.

Anthropic's Go, PHP, and Ruby examples use demonstration in-memory stores that stay self-contained and skip path validation. They are starting points. Before the portal ships, its handler needs the validation added, and the demonstration store has to be replaced with the school's own storage.